An IT helpdesk agent resets accounts and diagnoses printer faults through a series of tool calls. Employees complain that it takes too long, so the developer draws up a shortlist of replacements, every one of them smaller than the Claude model now in use.

The shortlist is missing half its candidates. When selecting a Claude model for latency, take candidates from the current lineup in Anthropic's models overview, above the present model as well as below it. A smaller model usually starts and writes faster, but a more capable one sometimes finishes a task in fewer turns. For an agent that makes a Claude API call on each turn, fewer turns can mean a shorter total wait.

He should add a larger model to the test and compare all candidates in seconds per completed task on his eval. Whatever a larger model adds in cost per task counts against the project's cost limit.